Months after a hackathon, the maker of a gardening-advice agent opens an old workspace and finds every test conversation still there. She had assumed finished runs cleared themselves.

The agent was built on Claude Managed Agents (beta, header `managed-agents-2026-04-01`), with testers' logins in vaults, which are per-user collections of third-party credentials. Sessions in Managed Agents are stateful resources, and their transcripts persist until you delete them. Removing the old conversations is a step she has to take herself.

Vaults and Managed Agents are also not eligible for zero data retention (ZDR). The one exception is self-hosted Managed Agents under Legacy ZDR. Her hackathon project was not self-hosted, so that exception does not cover it, and a small cleanup routine that deletes stale sessions keeps the workspace tidy.